While defining an agent that reconciles supplier invoices, a bookkeeper-turned-developer keeps searching the agent definition for a place to switch on step-by-step reasoning. He finds nothing and suspects that his agent answers without working things through.

Nothing is missing. His agent runs on Managed Agents, part of Claude Platform, where thinking (the reasoning Claude does before it answers) is always on. Managed Agents chooses the thinking configuration itself, so the agent definition offers no `thinking` field, either for enabling it or for disabling it. That field belongs to the Messages API.

His control is effort, set on the agent's model: higher when reconciliations come out shallow, lower when they cost too much or take too long. To confirm that reasoning happened, he can watch a session for the `agent.thinking` event, which reports thinking but carries no text.